**Q: We use Managed Agents from Java with several custom tools. When did the SDK start exposing a permission setting for custom tools, and what is the field called?**

The field is `permission_policy`, and custom tools in Managed Agents gained it in version 3.19.0 of the Anthropic Java SDK, dated 2026-12-09. The release described the change as adding Managed Agents custom tool policies.

That version made a second Managed Agents change together with it: `async_tools` was added in two places, on sessions and on deployments. The two names attach to different things, so look for `permission_policy` on a custom tool and for `async_tools` on a session or a deployment. Both require 3.19.0 or later of the Java SDK.